A firmware developer's repository does two jobs. It holds the device code, with compiler toolchains and board libraries attached as git submodules, and it is also offered as a Claude Code plugin through a marketplace entry with `"source": "./"`. He worries that colleagues who only want the plugin will download all those build dependencies.

On Claude Code v2.1.295 or later they won't, provided nothing in the plugin points into a submodule. Claude Code looks at root component directories like `skills/`, paths in the plugin's configuration, committed symbolic links, and submodule paths written in config or component files. When none of these reaches a submodule, it fetches no submodule for that plugin, which leaves out the build-only ones.

Earlier versions fetch every submodule. Newer ones also do so when they can't tell which hold plugin files, as with a root `SKILL.md`.